# From Chosen to Reported: The Two Tests a Latency Result Must Survive

In a measured latency search on a Claude API workload, being selected as a result is not the last step. A result is a *configuration* (a model, effort and thinking combination) plus the other changes switched on with it. Two tests follow selection, one for its parts and one for the whole.

**The first test examines the parts.** Each kept change is taken away once, with the others left on. The shift in seconds, quality and cost per task shows what that change contributes. The test also prunes: when removal alters nothing measurable on what the change targets, the change is taken out, because a result with fewer changes is preferred. Caching goes through this test too. So does any sweep setting where the result departs from the baseline (the current setup), whether model, effort, thinking or fast mode. For these, removal means restoring the baseline's value. A result that uses a different model and has fast mode on, where the baseline has it off, therefore gets one run on the baseline's model and another with fast mode off.

**The second test examines the whole.** A fresh full pass over the eval runs each result, up to two of the configurations tied with it, and the baseline. Where tasks were set aside, this pass uses them, and the report quotes its figures.

A result can still fall at this stage, in either of two ways: it misses the quality bar, or it exceeds the limit on the second wait, a wait constrained alongside the one being shortened. The next member of its tied set, or the next eligible configuration, takes its place and is re-run in turn.